Before a protocol is finalized, the user gets a pause to look at what has been drafted. Study design, sample size, primary endpoint and study duration are displayed, followed by the path `waypoints/02_protocol_draft.md` and the file's size. Nothing proceeds until the user picks an option, and Claude is instructed to show the fixed wording with no invented alternatives. The stop comes after Step 4 and is called the Protocol Completion Menu in the clinical-trial-protocol-skill of anthropics/life-sciences.